A freelance web developer, Tomás, notices that a plugin catalog in Claude Code looks stale. His plan is to delete the catalog and add it again, the way he would clear a browser cache.

That plan would cost him his plugins. When `claude plugin marketplace remove` takes a marketplace out of the last scope that declares it, Claude Code deletes the marketplace's cache and uninstalls every plugin installed from it. It also deletes those plugins' saved options, secrets and data where it can. A scope here is one of the `user`, `project` or `local` settings files.

What Tomás wants is a refresh, and Claude Code has a separate shell command for it that leaves his plugins in place:

```bash
claude plugin marketplace update your-marketplace
```

The update fetches new plugins and versions from the marketplace's source.